A mapping company still runs its coding agent on Claude Opus 5, and a developer there asks whether guidance from a second model would lower the bill. Anthropic tested that advisor pattern, in which an executor model works and consults an advisor model, in August 2026 on its internal agentic-coding benchmark.

With Claude Opus 5 as executor and a pre-release snapshot of Claude Fable 5.1 as advisor, the executor spent $1.26 USD less per attempt than Claude Opus 5 alone at its default effort. The consultations cost $2.47 USD, so the saving covered roughly half of the advice. At $6.21 USD per attempt, the pairing was the most accurate configuration measured at that time. For the mapping company, that result describes an accuracy purchase at a partial discount. It is specific to Claude Opus 5; a Claude Opus 5.5 executor saved almost nothing.